`TracerProvider` (full name `OpenTelemetry\SDK\Trace\TracerProvider`) is the piece of OpenTelemetry setup that tracing with the Anthropic PHP SDK depends on. Spans, the units of work that make up a trace, come from a tracer provider. Its timing rule is simple: the provider must be registered before the first Claude API call that should be traced. Registration therefore belongs in startup code that runs ahead of those calls.

```php
use Anthropic\Client;
use OpenTelemetry\API\Trace\Propagation\TraceContextPropagator;
use OpenTelemetry\SDK\Sdk;

// $tracerProvider is a TracerProvider built earlier.
Sdk::builder()
    ->setTracerProvider($tracerProvider)
    ->setPropagator(TraceContextPropagator::getInstance())
    ->buildAndRegisterGlobal();

$client = new Client(); // traced calls come after registration
```